Oluwaseun designs a retrospective board that teams open inside Zoom every week. He worries that authorizing returning users will throw them out to a browser tab partway through their session.

For subsequent opens, a Zoom App uses In-Client OAuth, which involves no browser redirect. The architecture reference in the partner-built Zoom plugin, in Anthropic's knowledge-work-plugins repository, gives the order. Zoom loads the frontend URL in its embedded browser, and the frontend makes two calls with the `@zoom/appssdk` SDK:

```javascript
zoomSdk.config({...})
zoomSdk.authorize({ codeChallenge, state })
```

The user approves in a Zoom popup. The `onAuthorized` event then fires with an authorization code, and the frontend sends that code to the backend. The backend exchanges the code plus the `code_verifier` for tokens, at which point the app is authorized.